During long refactoring sessions, backend developer Hassan forgets to check how full the conversation's context has become. A plain number doesn't catch his eye, and he wants something like a traffic light.

The Claude Code status line can provide one. This bar at the bottom of Claude Code runs a script, sends it JSON session data on stdin and displays the output. The multi-line example reads `context_window.used_percentage` and colors its context bar by thresholds: green under 70%, yellow at 70-89%, and red at 90% or more.

```bash
#!/bin/bash
input=$(cat)
PCT=$(echo "$input" | jq -r '.context_window.used_percentage // 0' | cut -d. -f1)
GREEN='\033[32m'; YELLOW='\033[33m'; RED='\033[31m'; RESET='\033[0m'

if [ "$PCT" -ge 90 ]; then BAR_COLOR="$RED"
elif [ "$PCT" -ge 70 ]; then BAR_COLOR="$YELLOW"
else BAR_COLOR="$GREEN"; fi

echo -e "${BAR_COLOR}${PCT}%${RESET}"
```

With this Bash script, which needs `jq`, 69% shows green, 70% yellow and 90% red.